Brand Voice, a plugin in the Claude marketplace, includes five agents: content-generation, conversation-analysis, discover-brand, document-analysis and quality-assurance. In the same order, they generate brand-aligned sales and marketing content, analyze sales call transcripts, search enterprise platforms for brand-related materials, analyze brand documents, and validate content and brand guidelines against brand standards.